The `returns` skill, part of the support desk example for the made-up Tamberwick Home in Anthropic's anthropics/single-agent-loop-kit repository, gives the agent five return reasons to choose from: `too_small`, `too_large`, `changed_mind`, `defective` and `other`. It tells the agent to pick the closest one from what the customer already said. A question about the reason is allowed in one case, which the skill words this way: "Only ask when they gave no hint."